A developer maintaining a parts-catalog search tool creates a workspace through a script and gets back `workspace_created_incomplete`, with a message telling her to update the workspace. Her organization has Legacy Zero Data Retention (ZDR). She is about to send the update as told.

Her organization falls under an exception. With the Claude Platform Admin API and Enterprise Frontier Safeguards customer-owned storage, which is in beta, `workspace_created_incomplete` means the workspace was already created. Most organizations follow the message, which usually says to update the workspace named in `error.details.workspace_id`. An organization with Legacy ZDR whose message says to update the workspace should archive that workspace and create a new one instead.

So she skips the update, archives the incomplete workspace, and creates a replacement. Simply resending the original create request would have made a second workspace alongside the first.